Revoking access to Claude's Microsoft 365 connector is possible at four levels. At the individual level, users disconnect via Customize > Connectors. At the admin level, on Team and Enterprise plans, Owners disable the connector in Claude organization settings, which affects all team members. At the permission level, specific permissions are revoked in Microsoft Entra Admin Center. At the tenant level, all permissions are revoked in that same admin center.